**`Can't read the current directory` in Claude Code**

Claude Code prints this message when it can't read its working directory for some reason other than the directory being deleted or moved, such as a permissions change. The text includes the error code in parentheses:

```text
Can't read the current directory (EACCES). Start Claude Code from a different directory.
```

A deleted or moved directory produces a different message, `The current directory no longer exists`.